What became of each candidate change once many speed-ups for a Claude API workload were weighed on an eval? A measured latency search answers with a fixed vocabulary. The change was kept, it was dropped, the outcome is can't tell, or it was not tried, and in that final case the entry has to say why, for instance "already in the baseline". These four answers are the only values allowed in the Status column of the options table.